`_state.json` receives up to two updates after a round of the `/claude-api hillclimb` loop, which iterates on a Claude-powered app against a fixed eval. The round number is updated every time. The `best` entry is conditional: it changes only when the round's test score beats it. The train score, taken on the cases read while iterating, has no say in that decision, so a round that improves train alone advances the round number and leaves `best` as it was.